A freelance consultant, Ingrid, has just pointed a client's Claude API trace export at a new collector. Before ending the engagement, she wants to check on demand that the collector can be reached and that it accepts the headers she registered.

The Claude API has a test call for each telemetry destination, which is an OpenTelemetry destination registered for an organization:

```
POST /v1/organizations/telemetry_destinations/{destination_id}/test
```

This request sends a single test span named `anthropic.test` to the destination, using the headers registered with it. The span goes out once, with no retries, and the API reports the destination's answer. Because there is only one attempt, the answer Ingrid sees reflects that single send. The fixed name also gives her something specific to search for in the client's collector: one span called `anthropic.test`.